For easier debugging, the developer of a pub-quiz generator began each system prompt with a freshly generated UUID, followed by thousands of lines of trivia notes that never change. Savings from reusing those notes vanished, even though the notes themselves were untouched.

This is the main pitfall of prompt caching in the Claude API. The cache is a prefix match: it compares requests from their beginning, and a difference of even one byte anywhere in the prefix invalidates everything after it. A new identifier on the first line therefore takes all the trivia notes with it.

The Python SDK shows the symptom on the response:

```python
print(response.usage.cache_read_input_tokens)  # tokens served from cache
```

When this stays at zero over requests that should share a prefix, something is silently changing it. Typical causes are a UUID or `datetime.now()` in the system prompt, unsorted `json.dumps()` output, or a varying tool set. Removing the UUID from the prompt fixes this case.